Is the cache being hit? What share of requests is already batched? Does input or output dominate? Which models, API keys and workspaces account for most of the money? A Claude API cost audit gets direct answers to all four from the measured profile that the Usage and Cost Analytics API supplies, with the hit rate coming from `cache_read_input_tokens` compared with uncached input. For a Claude Enterprise organization the list is shorter: batch share and the key and workspace breakdowns depend on splits that it does not have.